**Coupler.io in the Claude marketplace**

Coupler.io is one of the plugins listed in the Claude marketplace, where it can be added to Claude through the listing's "Add to Claude" link. Its tagline states its purpose in one line: "Access business data from hundreds of sources."

The plugin works by connecting Claude to the user's own Coupler.io data flows. These data flows are the route by which business data reaches Claude. Once the connection exists, the analysis takes place within Claude. The listing names four kinds of data explicitly, which are multi-channel marketing, financial, sales and e-commerce data, and it extends the scope to other business data as well. For queries, it singles out marketing, sales and finance metrics, drawn from hundreds of sources.

Two actions describe what happens to the data: fetching and transforming. According to the listing, the plugin fetches raw data from outside platforms and transforms it into "actionable intelligence." Four platforms serve as its examples: Google Ads, Facebook, HubSpot and Salesforce. The listing introduces them with the word "like," so they illustrate the range of platforms without marking its limit.

The stated goal of that processing is "smarter, faster decision-making with accurate, up-to-date business information." That phrase is the listing's own claim about the benefit, and it pairs two qualities of the decisions (smarter and faster) with two qualities of the information behind them (accurate and up-to-date).